Priyanka builds a scheduling tool for dental clinics, and receptionists open it inside Zoom every morning. When their permission has to be granted again, she wants them to stay where they are instead of being sent out to a browser tab.

The partner-built Zoom plugin in Anthropic's knowledge-work-plugins GitHub repository covers this case. Its zoom-apps-sdk skill contains an example called In-Client OAuth with PKCE, a pattern that authorizes users without leaving the Zoom client. The example calls it the "Best UX for returning users."

In practice, her backend creates a secret code verifier and a hashed challenge (the PKCE part), her frontend passes the challenge to `zoomSdk.authorize()`, and Zoom shows the receptionist a popup. The code that comes back is traded on the backend, together with the verifier, for an access token. The example file is `partner-built/zoom-plugin/skills/zoom-apps-sdk/examples/in-client-oauth.md`.